**`connectors.rbac_roles.list` (Anthropic Python SDK, beta)**

`client.beta.organization.connectors.rbac_roles.list(connector_id, **params)` lists the RBAC (role-based access control) roles for one of an organization's connectors. This beta method of the Anthropic Python SDK takes the connector's ID as its first argument and calls GET /v1/organizations/connectors/{connector_id}/rbac_roles. Its return type is `SyncPageCursor[BetaConnectorRBACRole]`, so each item on the page is a `BetaConnectorRBACRole`. Here `client` stands for the SDK client.

```python
roles = client.beta.organization.connectors.rbac_roles.list(connector_id)
# SyncPageCursor[BetaConnectorRBACRole]
```